A mobile-game team has an agent that fixes bugs and checks its work through their own test command. They want the SDK to execute that command, and they do not want execution to end on a timer during a quiet spell.

The Claude Managed Agents session tool runner in the TypeScript SDK does this. It takes the session ID first and an options object second:

```typescript
const runTests = betaZodTool({
  name: "run_tests",
  description: "Run the test suite",
  inputSchema: z.object({ test_path: z.string() }),
  run: async () => "All 42 tests passed.",
});

const runner = client.beta.sessions.events.toolRunner(session.id, { tools: [runTests], maxIdleMs: 0 });
```

`tools` holds `betaZodTool` definitions, each named as on the agent, so `run_tests` matches the agent's custom tool. `maxIdleMs: 0` means no idle timeout. The runner sends no confirmations and shows no messages, so the team's event loop runs beside it. The latest SDK is required for safety: an older runner can run a denied call.